**Q: My teammate says that as long as we stay under the per-minute numbers on the Claude API, nothing else bounds our usage. Is she right?**

She's missing one limit. Claude API limits are organized into usage tiers, and every tier carries spend limits in addition to its per-minute rate limits. A spend limit is the maximum monthly cost for API usage.

The two measure different things. Rate limits count requests per minute (RPM) and tokens per minute (TPM), while the spend limit looks at cost over a month. Staying below your RPM and TPM therefore says nothing about where you stand against the monthly maximum. Your organization's figure is on the Spend limits page of the Claude Console: https://platform.claude.com/spending/spend-limits.